Binder Gauntlet's developability descriptors include two smaller groups. "Size and interface" holds length, molecular weight and the surface buried in the interface on the binder side. "Other" holds lysine count, helix-favouring residue share, the instability index, and absorbance at 280 nm of a 1 mg/ml solution calculated from Trp and Tyr content, where zero means not measurable. Of the instability index, the back-tests page says it is "shown because it is asked for, not because it discriminates".